**What does hardening an Agent SDK deployment involve?**

*Our Claude Agent SDK app already runs in a container. What areas should a security review look at before launch?*

Secure deployment of the Claude Agent SDK covers three areas: network controls, credential management, and isolation hardening.

A shared container serving several tenants gives an example of each. On the network side, apply per-tenant egress rules at your proxy, such as distinct outbound IPs or domain allowlists. For credentials, when each tenant supplies its own API key, keep your own credentials out of the container. For isolation, pass `settingSources: []` in TypeScript or `setting_sources=[]` in Python to skip user, project, and local settings. Also set `CLAUDE_CODE_DISABLE_AUTO_MEMORY=1`, because auto memory loads into the system prompt regardless of that option. These are examples, and full tenant isolation needs further steps.